**`repositories` and `read_only_repositories` in an update body**

In the Claude Tag API (beta, Claude Enterprise only), Update Bundle Repositories treats the write access field `repositories` and the read-only field `read_only_repositories` by the same rules. A list of entries replaces that list, ignoring order, letter case, and repeats. An empty list or `null` clears it. A field left out changes nothing in that list. The update reaches running sessions too, though not immediately.

This JSON body replaces the write access list and leaves the read-only list alone:

```json
{"repositories": ["acme/api"]}
```